A ski resort's conditions hotline limits Claude calls to one minute, but the "taking too long" message sometimes appears only after about three. The developer also wants slow replies logged separately from other network trouble.

The client was created with `new Anthropic({ timeout: 60 * 1000 })` from the Anthropic TypeScript SDK (`@anthropic-ai/sdk`). That `timeout` limits a single attempt. When an attempt exceeds it, the SDK retries the request, twice by default, which explains three one-minute waits. If the last attempt also times out, the SDK throws `APIConnectionTimeoutError`.

That class is a subclass of `APIConnectionError`, so a check for `APIConnectionError` matches it as well. To log slow replies separately, test for `APIConnectionTimeoutError` first. To get the error after a single attempt, disable retries with `maxRetries`:

```typescript
import Anthropic from "@anthropic-ai/sdk";

const client = new Anthropic({ timeout: 60 * 1000, maxRetries: 0 });
```